**`first_page.data`: the items of one page (Anthropic Python SDK)**

`first_page.data` holds the items that came back on a single page of a Claude API list result, so looping over it covers that page only. The neighboring attribute `first_page.last_id` is the next page cursor. In the Anthropic Python SDK's async client, the page comes from awaiting the list call, and non-async code omits the `await`.

```python
first_page = await client.messages.batches.list(limit=20)

for batch in first_page.data:
    print(batch.id)

print(f"next page cursor: {first_page.last_id}")
```